**Q: Is there a way to call just one tool on the healthcare plugin's documents server from my shell? Setting up a whole MCP handshake for a quick check feels like a lot.**

The documents server in anthropics/healthcare has a CLI mode for this. Pass a tool name and its JSON arguments, and it runs that one tool call without MCP:

```
node servers/documents/src/index.mjs <tool> '<json-args>'
```

On success the result JSON goes to stdout. On error the process exits 1 and writes to stderr. Running the file with no arguments starts the MCP server over stdio instead. A second form, `<tool> -`, reads the JSON from stdin, which is how the contracts engine's workers send document text without shell escaping.